Months ago, someone at a small publishing house set up Claude in the editors' Slack channel and gave it careful instructions. Now Olu, the new systems administrator, wants to bring that channel under Terraform with a short block that sets only `enabled = true`.

That apply would erase the instructions. When a channel is already set up for Claude Tag, the `anthropic_beta_claude_tag_slack_channel` resource in the Anthropic Terraform provider (public beta) takes it over. The first apply clears any stored `enabled`, `instructions`, `model`, `environment_id` and `guest_policy` that the `settings` argument leaves out. The plan does not list these clearings, so reviewing it gives Olu no warning.

A cleared setting is inherited from then on, and its old value cannot be restored. Olu should import the channel and run a plan first, then write every value that the editors want kept into `settings`.